**Queued messages and editor selection in Claude Code for JetBrains**

A queued message is one you submit in Claude Code while Claude is still working. When Claude Code is connected to a JetBrains IDE, each prompt includes your current editor selection as context, and a queued message keeps the selection you had at the moment you pressed `Enter`. Anything you select in the editor afterward doesn't change what that message carries.